### Testing a status line script with mock input

Mock input is sample JSON piped into a Claude Code status line script so that the script can be run on its own, before it is configured as the status line. Claude Code delivers session data to the script as JSON on stdin, and a hand-written sample imitates that. Testing independently this way helps avoid script errors and hangs.

```bash
echo '{"model":{"display_name":"Opus"},"workspace":{"current_dir":"/home/user/project"},"context_window":{"used_percentage":25},"session_id":"test-session-abc"}' | ./statusline.sh
```